# Design note: dividing duties for a customer-held EFS bucket

This note covers a company on Claude Platform that links an Enterprise Frontier Safeguards (EFS) workspace to a customer who keeps their own Amazon S3 or Google Cloud Storage bucket. Some duties can be carried out only by the company, and others only by the customer.

**The company controls routing.** Its application decides which workspace a customer's request goes through. A routing mistake may go unnoticed, because an unlinked workspace does not turn the customer's requests away. It accepts them and subjects the data to that workspace's key, bucket, and retention settings, in place of the customer's. The routing layer should map the customer to the linked workspace and attach the customer's user profile ID to every request.

**The customer handles Safety Cases.** Anthropic does not notify the customer about a Safety Case, so discovery depends on alerts for new files that the customer configures. The reply is also the customer's job, since the company is unable to respond in their place. The customer answers with a response file, which on Google Cloud Storage goes in the customer's own folders.

**Asking for more time passes through the company.** The response period for a Safety Case lasts 7 days. If that is too short, the customer has to let the company know while the period is still open. A named contact at the company gives the customer somewhere to send that message, and working alerts leave more of the 7 days for preparing a response.